A person may want Claude to take action directly in the tools they use for their job, or may want gathering information to be a seamless part of working with Claude. The Claude feature aimed at both needs is connectors. They differ in role from Projects, which store knowledge for Claude to reference, and from Skills, which define processes for Claude to execute: connectors extend Claude's reach into the places where work takes place.